After a reorganization at a biotech company, Kenji wants to tidy up how teams in the identity provider (IdP) line up with roles in Claude Enterprise. He assumes it is a back-office edit that nobody will notice. In Claude Enterprise, group structure is one of four settings that are hard to undo, because most controls attach to groups. Changing a live IdP-group-to-role mapping shifts access for every member that the mapping covers. Surfaces (the places members use Claude), connectors and spending caps are all decided by group. Before editing, Kenji should work out which members the mapping covers and how their access would move. For a new rollout, the same reasoning argues for designing groups carefully during the Structure & Identity decision.